**When do I stop looping? I'm sending tool output back to a script Claude wrote, and I don't know what "finished" looks like.**

Watch for `stop_reason: "end_turn"`. Programmatic tool calling on the Claude API lets Claude's code, running in a code execution container, call your tools. The workflow wraps up after that code completes. The final response's `content` array holds two blocks in order. First comes a `code_execution_tool_result` block reporting the run, and after it a `text` block carrying Claude's answer for the user, such as a summary of the top five customers by revenue. A response with `stop_reason: "tool_use"` and a `tool_use` block whose `caller` names a code execution version means the code is still paused on you. The feature needs code execution tool version `code_execution_20260120` or later.